**Recipe: Computing Operational Metrics for a Claude Ticket Router in Python**

The Python function below turns ticket records into five metrics for a support system in which Claude routes tickets. It makes no API calls. The field names are illustrative and should be mapped to your own ticketing system.

```python
from statistics import mean

def routing_metrics(tickets, agent_days):
    resolved = [t for t in tickets if t["resolved_at"]]
    non_critical = [t for t in resolved if not t["critical"]]
    return {
        "assignment_minutes": mean(
            (t["assigned_at"] - t["submitted_at"]).total_seconds() / 60
            for t in tickets
        ),
        "rerouting_pct": 100 * mean(t["reassigned"] for t in tickets),
        "escalation_pct": 100 * mean(t["escalated"] for t in tickets),
        "handling_hours": mean(
            (t["resolved_at"] - t["submitted_at"]).total_seconds() / 3600
            for t in non_critical
        ),
        "resolved_per_agent_day": len(resolved) / agent_days,
    }
```

`assignment_minutes` is time-to-assignment. Best-in-class systems often average under 5 minutes, and many pursue near-instantaneous routing, which LLM implementations allow. Faster assignment generally means quicker resolutions and better customer satisfaction.

`rerouting_pct` should fall below 10, with top-performing systems at 5 or less. `escalation_pct`, the share of tickets passed to higher support tiers, should stay below 20, with best-in-class systems at 10 or less. Fewer reassignments suggest that the initial routing was more accurate, and fewer escalations often indicate the same.

`handling_hours` is average handling time, from the start of a ticket to its resolution. The code filters to non-critical tickets because the 24-hour ceiling that many organizations aim for covers those issues. Industry and complexity change the benchmark widely, and efficient routing can cut this time significantly.

`resolved_per_agent_day` is agent productivity, which can also be tracked per hour. Compute it for periods before and after the new routing system, and look for a 10–20 percent improvement.